Ingrid fixed one warning in a developer's remote session on a Linux server, and a second warning showed up that she hadn't seen before. She wonders whether her change broke something.

It may have been waiting all along. In SSH remote sessions, Claude Desktop can show the `overridden` sandbox message, which says the organization's sandbox policy isn't fully applied on the host, and a separate policy message. With Claude Desktop 3.6556.1 or later, a session that shows one of the two doesn't add the other until the first no longer applies.

Administrators like Ingrid can still see both results. The organization's collector receives the event of the check whose message is held back, and the **Sandbox** row of `/status` keeps showing the sandbox's state. Looking at those two places reveals a sandbox problem that the session hasn't yet announced.